**Is Claude's token counting endpoint ZDR-eligible?**

Yes, with one condition. Token counting on Claude Platform, the feature behind the `messages/count_tokens` method that reports a message's input tokens before you send it to Claude, is eligible for zero data retention (ZDR). Restrictions apply to the group of models designated Covered Models.

Eligibility of the feature therefore doesn't settle the question for every model. Check whether the Claude model you name in the counting request is a Covered Model and which restrictions apply to it.